Two products share one engineering team at an HR-technology company. One is an open chat where recruiters ask Claude anything. The other scores job postings for readability from a single button. The team wants to know which clients need vetting before their safety data can sit outside Anthropic.

Under Enterprise Frontier Safeguards (EFS), in beta for customer traffic on select models, eligibility is required in two cases.

First, when the offering is promptable (end users send open-ended prompts and get open-ended output) and the company holds the key and bucket, each customer must be eligible. That covers the recruiter chat.

Second, any customer who holds their own key and bucket must be eligible, whether or not the offering is promptable. A client who uses only the scoring button but wants its own bucket falls here.

In the standard flow, the company checks eligibility and marks the customer's user profile, then Anthropic approves or declines.